`status.outcome` is the string on a `platform_federated_authentication` activity in the Claude Compliance API feed that states whether the token exchange succeeded or was denied. The activity covers federated workload identities exchanging OIDC tokens for Anthropic API credentials, and also OAuth apps authenticating with a token from their identity provider. For an OAuth app's attempt, the value "success" has a narrower meaning: the app authenticated, which is not a statement that credentials were issued.